A contractor named Dario finds a sample workflow among the Zoom plugin's files and wonders whether he can copy its URLs straight into his client's integration.

The Zoom plugin in Anthropic's `knowledge-work-plugins` repository separates these two jobs. Its Marketplace API reference, `marketplace-apps.md` in the `rest-api` skill, is meant for endpoint discovery and inventory. The skill's `examples/` folder is meant for orchestration patterns, meaning how calls are combined into a workflow. The reference states it this way: "Use `../examples/` for orchestration patterns, not as the canonical source of path names."

The reference is the better place for paths because its methods and paths are generated from the official Zoom API Hub `paths` object. Dario can borrow the flow of calls from the examples, but he should take each path name, such as `/marketplace/apps/{appId}`, from `marketplace-apps.md`.